Search and fetch results that have already been consumed do not have to come back in the Claude API response. Since June 11, 2026, an agent builder can have those result blocks dropped by means of the `response_inclusion` parameter, and no beta header is involved. The parameter came with new tool versions: the web search tool offers it as `web_search_20260318`, and the web fetch tool offers it as `web_fetch_20260318`.